**I've heard that calling `to_h` on a model in the Anthropic Ruby SDK doesn't give you a copy. True? I want to send a response object back in the next request.**

True. `to_h` is the model's live storage, so `dup` it before changing anything:

```ruby
copy = model.to_h.dup
```

When relaying API output into a new request, the repository's CLAUDE.md says to carry across either the model itself or a copy of its raw hash. Rebuilding from the typed readers is the mistake to avoid, because a reader raises `ConversionError` when its value failed coercion into the modeled type. In that case the raw value is still available through `model[:key]`.